**I moved my C# MCP server to Duende's `AddOAuth2Introspection`. Now I can't find `OnChallenge`, and introspection outages show up as 401s. Did I misconfigure it?**

That is how the handler in `Duende.AspNetCore.Authentication.OAuth2Introspection` behaves, and a Model Context Protocol (MCP) server has to work around both points.

The handler answers an introspection failure with a `401`, the same as for an inactive token. In `OnAuthenticationFailed`, check `context.Error` and throw unless the token is inactive. The client then gets a `500` rather than a `401`, which would make it sign the user in again.

The handler also has no `OnChallenge` or `OnForbidden` event, and its `401` carries no `WWW-Authenticate` header. Write the `401` and `403` challenges somewhere else, such as in an `IAuthorizationMiddlewareResultHandler`.